**Q: An older colleague insists that citations and mid-conversation system messages force us onto the beta client in C#. True?**

No. Both work through the ordinary, non-beta `client.Messages.*` endpoint in the Claude API C# SDK. The same holds for vision, search results, and request and response headers. For all of these you build requests with the types in `Anthropic.Models.Messages`, including that namespace's `MessageCreateParams`.

The beta path, `client.Beta.Messages.*` with `Anthropic.Models.Beta.Messages` types, is for features such as context editing, task budgets and the advisor tool. Using images, citations, search results, headers or a system message partway through a conversation is no reason to switch to it.